With a deadline three weeks out, the owner of an electrical contracting shop wants to learn quickly whether an opportunity is worth pursuing before anyone starts writing. His sister, who runs an animal rescue, has the same question about a foundation grant.

They should check different things first. In the grant-rfp-writer skill from Anthropic's Small Business plugin, the go/no-go decision, meaning the choice of whether to pursue an opportunity, differs sharply by organization type. A nonprofit's hard stops are usually eligibility and geography. A contractor's are usually past performance thresholds and bonding.

The skill says to build the organization profile knowing which type the organization is, because that determines which checks kill a bid fastest. He would look first at past performance thresholds and bonding, while she would look first at eligibility and geography.